A designer at Kwame's studio left her old phone in a taxi and says she has already removed it from her Claude account. Kwame, who administers the organization, would like to see that removal for himself. Anthropic's Compliance API logs changes to trusted devices, which are devices that can be used to confirm a user's identity for sensitive actions. Enrollment is `trusted_device_enrolled`, removal from the account is `trusted_device_revoked`, and `trusted_device_credential_rotated` means the device's identity-verification credential was rotated to a new key.

```
GET /v1/compliance/activities?activity_types[]=trusted_device_revoked&activity_types[]=two_step_verification_method_removed
```

Two-step verification is tracked under separate types: `two_step_verification_method_added` when a method is added to a user's account and `two_step_verification_method_removed` when one is removed. Kwame requests both kinds of removal, then looks for the matching enrollment and addition types once she has set up her new phone.